`HookJSONOutput` is the return type of a hook in the TypeScript Agent SDK (`@anthropic-ai/claude-agent-sdk`). It is a union with two members. The first, `AsyncHookJSONOutput`, is a small object with a required `async: true` and an optional numeric `asyncTimeout`. The second, `SyncHookJSONOutput`, is the larger shape that holds fields such as `decision` and `hookSpecificOutput`.

```typescript
type HookJSONOutput = AsyncHookJSONOutput | SyncHookJSONOutput;

type AsyncHookJSONOutput = {
  async: true;
  asyncTimeout?: number;
};
```